**One value that sums up Anthropic's enforcement on an end customer**

A platform that registers its end customers as user profiles in the Claude API (beta) can read Anthropic's enforcement position on each one from a single value. That value reflects two inputs, the profile's open enforcement actions and any identity check that Anthropic is reviewing, and it reads `banned`, `restricted`, `pending` or `unrestricted`. It arrives as `enforcement_status` in the `BetaUserProfile` response to `POST /v1/user_profiles`. A request sent with `user-profiles-2026-09-04` or an earlier user-profiles beta header does not receive it.